# Briefing: what can and cannot be changed in a regulatory-legal profile

**Subject.** This briefing covers the limits on `/regulatory-legal:customize`, the skill for editing a regulatory practice profile in the regulatory-legal plugin of Anthropic's claude-for-legal GitHub repository.

**Open to adjustment.** Users can edit the policy library, which tracks the indexed internal policies, the path to each and an owner per policy. They can also edit the gap response process, which states who does triage, the SLA per severity and the downstream owners in policy, product and training. The materiality threshold is adjustable too. It determines when a regulatory change rises to "notable" as opposed to "report" or "digest only", and it acts as a filter on the output of `/reg-feed-watcher`, the skill that sweeps regulator feeds.

**Adjustable with a warning.** When a user lowers the materiality threshold toward the level at which the digest would become noise, the skill directs Claude to warn them.

**Redirected.** Claude is instructed never to delete a section of the profile. A user who asks to drop a regulator is offered the `[Monitor only]` marking, with the explanation that monitoring pulls the feed out of the active digest and retains it in the archive.

**Fixed.** The skill describes three safeguards as load-bearing and tells Claude not to remove them. They are the `[verify]` tags attached to cited regulations, the source attribution on feed pulls and the `[review]` flag on gap triage. A team can therefore change who triages gaps and under what SLA, while the `[review]` flag on that triage stays in place.